**What license covers the Claude for Financial Advisors repo, and who holds the copyright?**

The anthropics/claude-for-financial-advisors repository on GitHub is licensed under the Apache License, Version 2.0, and its README links to a file named LICENSE. The copyright notice reads "Copyright 2026 Anthropic PBC." The repository contains a plugin that gives financial advisors ready-to-run workflows for Claude Cowork, written as plain instructions in Markdown and JSON. Anthropic labels it a reference implementation that is not actively maintained or monitored, and provides the project AS IS, without warranty.